**My app fetches a resource from an MCP server and I want to upload it as a file. Must I build the file object by hand?**

The Anthropic SDKs can do that conversion. Among the client-side MCP helpers, which apply when you manage your own Model Context Protocol connection, one converts an MCP resource to a file object for upload.

Python calls it `mcp_resource_to_file(resource)` and TypeScript calls it `mcpResourceToFile(resource)`. In C# it is `BetaMcp.ResourceToFile(resource)`, in Go `mcp.ResourceToFile(resource)`, and in PHP `BetaMcp::resourceToFile($resource)`. Two languages use a plural name: Java has `BetaMcp.mcpResourceFiles(resource)` and Ruby has `Anthropic::Mcp.resource_to_files(resource)`. The Rust SDK doesn't have client-side MCP helpers.

To place the resource in a message as a content block instead, use the companion helper, `mcp_resource_to_content(resource)` in Python.